Solar-panel installers generate a lot of meter logs, and a developer at one such company wants a helper that writes and runs its own cleanup scripts. She has a rough plan for gluing together a model call, a container and a progress feed by hand.

Claude Managed Agents, in beta on the Claude API, already divides that work into parts, and a first app takes five steps:

1. Install an Anthropic SDK, for example `pip install anthropic` for Python.
2. Create an agent, which holds the model, system prompt and tools.
3. Create an environment, which defines the sandbox where the agent runs.
4. Create a session, a running instance of the agent, by passing it the agent's ID and the environment's ID.
5. Open the session's event stream, send a user message and process events as they arrive.

On Claude Platform on AWS or Claude Models on Google Cloud (Anthropic managed), follow that platform's setup steps and adapt the examples.